Tomasz maintains a code generator that turns the Model Context Protocol (MCP) TypeScript schema into typed classes. He worries that an upcoming cleanup will delete definitions and leave his output full of dangling references, so he considers copying the old definitions into a private file.

That copy is not needed under SEP-2577, the MCP proposal created 2026-04-14 that deprecates Roots, Sampling and Logging. In `schema/draft/schema.ts`, the proposal adds `@deprecated` JSDoc annotations, which are comment tags, to the items belonging to those three features. It removes no types, no interfaces and no union members. His generator still finds every definition, now with a deprecation tag attached.

Removal may come later: specification versions released more than one year after the deprecating version MAY drop the features. SEP-2577 is Final and kept as a historical record, so the current specification governs.